# The life of a compaction block

A `compaction` block is what the Claude API returns when an application requests on-demand compaction (beta `compact-2026-09-04`). It holds readable summary text in `content` and a `signature`. Each stage of its life has a characteristic failure.

**Creation.** A transient server problem while producing the block surfaces as a 529 `overloaded_error` with `error.details.error_code` set to `compaction_unavailable`. The same error can appear when the server reads a block sent back to it. Retry in both cases.

**Storage.** Save the block untouched. Editing `signature` or `content` leads to a 400 `compaction_signature_invalid` or `compaction_content_mismatch`. Serialization that adds fields also breaks it: `citations: null` draws a validation error like `messages.0.content.0.compaction.citations: Extra inputs are not permitted`.

**Display.** Don't show the summary to end users. On Claude Opus 5.6 and Claude Sonnet 5.6, the default prompt tells Claude to drop values that the system prompt or system messages say not to reveal, keep the rule protecting each one, and allow what the user shared. A custom `instructions` prompt should say the same. Even so, confidential values can end up in the text.

**Reuse.** The block goes first in `messages`. Summarized messages left ahead of it cause a 400 `compaction_block_misplaced`. The beta header must travel with every request carrying the block; when it is missing, the 400 says only that `compaction` isn't among the expected content block types. (A compaction request lacking the header gets a clearer message: `requires anthropic-beta: compact-2026-09-04`.)

**Retirement.** After compacting again, send the newest block alone, since two blocks in one request return a 400.

Most of these 400 messages state what to remove or resend. Only some include a `compaction_` error code, and parameter errors carry just the message.